Claude for Manufacturing's `approval-gates.md` tells its skills how to handle many confirmations: put them to the user one at a time, and record only what was actually confirmed. The file explains that a fourteen-row table headed "confirm or correct each line" draws a single "looks fine," which confirms nothing. The rows nobody read, it says, are the ones that get joined wrong.